A fiction-writing app produces chapters with Claude that often pause midway and get continued. The founder worries that the first half of a chapter is charged as generated text once, then charged as generated text again when the response picks up.

With Resumable Messages, the Claude API beta feature (header `resumption-2026-10-08`) that resumes a turn over several requests, no output counts toward `output_tokens` twice. The earlier text that the model sees on a resuming request is billed as input instead.

One case does raise the output bill. When a turn is refused and another model takes over, that model may start the refused text again. The app then pays for the output of both models: what the first model wrote and what the second one wrote. The founder's cost estimate should treat those chapters as having two sets of output.